Six languages need labels in the back-office tool of a weather-briefing service for sailors, which runs on the Claude API. One screen shows why someone at Anthropic looked at or kept a message, and the developer must tell the translators how many explanations to prepare.

The list is finite. Access Transparency, which reports such actions to eligible customers on the Compliance API Activity Feed, puts the explanation in `reason_code`, and that set is closed. Anthropic commits to updating its Access Transparency page if it ever introduces a new code.

Two codes concern investigations and need different wording. `safety_review` means content was viewed as part of a usage-policy or safety investigation. `policy_violation_investigation` means content was preserved during a Trust and Safety policy-violation investigation. With `incident_response` and `csae_report`, the translators have four strings per language.